**Letter to a new teammate on starting a Claude API cost analysis**

Welcome aboard. Your first assignment is a support assistant whose Claude API bill has grown, and you will be tempted to open the code and start ranking savings ideas. Send one question to the owners before you do: does the application log `response.usage`, the token accounting returned with each response, for every request? If it does, ask for one representative day. Those records need no API calls, so they are free to collect. They replace guesses about cache hit rate, the split between input and output, and thinking spend with measurements, and they settle which unit you may use when quoting each savings ceiling (the most a change could save).

Two parts of the logged object deserve attention when they are present.

- `usage.output_tokens_details.thinking_tokens` meters the tokens spent on thinking. Read it directly wherever a response includes it. Some responses may lack the field, and for those you have no direct reading.
- `usage.iterations` itemizes the tokens of a step that the server ran during the request, compaction being one example. Add the iterations together, because the top-level counts alone are not the figure to rely on for such a request.

The owners may reply that nothing is logged. Keep going anyway. Build your estimate from the request-building code: the size of the system prompt and tool schemas, the depth of the loop, the `max_tokens` value, the presence of `cache_control` breakpoints. Then put "log `response.usage` per request" on your list of proposed diffs. It belongs with the free wins, the changes that leave output quality untouched.